**Questions and answers: estimating size and cost across Claude models**

**How much text fits in a 1M-token context window?**
With the current Claude tokenizer, which arrived with Claude Opus 4.7, the estimate is 555k words, or about 2.5M Unicode characters. An estimate of 750k words belongs to models before Claude Opus 4.7.

**Do Claude Fable 5.2, Claude Sonnet 5.6 and Claude Haiku 5.5 differ in limits?**
They do not differ in context or synchronous output. Each offers 1M tokens of context and up to 128K output tokens on the synchronous Messages API.

**What are their base prices?**
Per million tokens, Claude Fable 5.2 charges $8 for input and $40 for output, and Claude Sonnet 5.6 charges $2 and $10. Claude Haiku 5.5 starts from $0.10 and $0.50.

**Is a prompt caching read always 10% of the input price?**
No, the share depends on the model. It is 2.5% of base input on Claude Fable 5.2, Claude Fable 5.1, Claude Mythos 5.2 and Claude Mythos 5.1. It is 5% on Claude Sonnet 5.6, Claude Sonnet 5.5, Claude Opus 5.6 and Claude Opus 5.5. Other models, such as Claude Opus 5, charge 10%. A million cached tokens therefore cost $0.20 to read on Claude Fable 5.2, $0.10 on Claude Sonnet 5.6 and $0.50 on Claude Opus 5.

**How do their thinking settings compare?**
All three use adaptive thinking, where the model decides how much to think and the effort parameter steers it. It is always on for Claude Fable 5.2 and Claude Sonnet 5.6. Effort on the Claude API defaults to `high` for Claude Fable 5.2 and `medium` for Claude Sonnet 5.6 and Claude Haiku 5.5.

**Which has the latest reliable knowledge cutoff?**
Claude Sonnet 5.6 does, at Oct 2026. Claude Fable 5.2 and Claude Haiku 5.5 both have Jun 2026.